MCP connector invocations, artifacts created and distinct connectors used are also measured for chat activity that happens with Chat and Cowork unified switched on, the mode that brings Cowork's features into claude.ai chat. List User Activity (`GET /v1/organizations/analytics/users`, Claude Enterprise, `read:analytics` key) reuses the `chat_metrics` definitions and names for them: `connectors_used_count`, `distinct_artifacts_created_count` and `distinct_connectors_used_count`, found under `chat_cowork_unified_metrics.chat`. Over a date range the distinct connector figure is typically within 2%, and aggregated rows return null for it when it cannot be computed.